# From cost to sendable quote: Steps 5 to 8 of quote-build in order

Once the cost of a make-to-order job is built, the `quote-build` skill in Anthropic's Claude for Manufacturing plugin moves through four more steps.

**Step 5, quantity breaks.** Setup does not scale with quantity, so its amortization is recalculated for every quantity the customer requested, and each break shows setup's per-unit share. According to the skill, spreading that fixed cost over more units is the whole reason unit price falls with volume. Setup and run hours remain distinct at each break and on each rung, a rung being one level of the skill's ranked ladder of hour sources. A lumped total is declared to have an unknown split and is never re-amortized; the highest rung with a split drives the arithmetic.

**Step 6, margin.** The plant's configured rules set it, and it gets a line of its own on the internal cost sheet so that the estimator sees the negotiating room exactly.

**Step 7, promised date.** The planning export is read to test the requested date against committed work and lead times for material and outside processing. Work content is setup plus run hours by work center from each operation's winning rung, and the check names that basis. When the date fails, the earliest achievable date is given. Lacking an export, the quote states a lead time marked "not checked against shop load".

**Step 8, assembly and outbound check.** The customer block is read alone. It fails if it holds hours, ranges, rungs or sources of hours, cutting-data labels such as `plant_library`, variances, `probable_standard`, anything from `cost_down_proposals`, rate values or their multiples, "margin" in any form, the pricing rule used, or a customer name besides the addressee's. A failed block is rewritten, not annotated, before sending. The full list is *The outbound document check* in `shared/secret-config.md`.